A policy writer publishes an updated guideline and suspects that several of his older posts now contradict it. Hunting them down is a chore he reaches about once a month.

Anthropic's case study of the cybersecurity company Cyera describes an employee who handled the same chore with Claude. Cyera's privacy and GRC analyst pointed a Claude agent at his own back catalog. Whenever he publishes something new, the agent scans everything he has ever posted in the domain, flags what newer policies have invalidated, and opens tickets assigned to him. The flagged items land in his own queue as tickets. According to the case study, a cleanup he had gotten to maybe once a month moved to running every week.